**Requiring a prompt before a panel restarts a service**

Site reliability engineers at a streaming company use an interactive panel in their Claude Desktop on 3P Code sessions. It comes from an MCP server that Claude Code connects itself, and one of its tools restarts services. Their administrator, Piotr, wants a person to confirm every restart.

The panel is an MCP App widget, and in Claude Desktop 20.3155.0 or later it can call its own server's tools without a click. Piotr adds an ask permission rule for the tool to Claude Code's managed settings, so Claude Code asks before each call. A deny rule blocks the tool instead.

If the device or WSL distribution has no managed settings yet, he first reads the procedure for adding a key to Claude Code managed settings. Otherwise the new settings can replace the policy that Claude Desktop supplies to Claude Code, or end WSL sessions.